**Q: I run litigation in-house and a new dispute just landed. Is there something in Anthropic's claude-for-legal repo for getting it onto my list of cases?**

Yes. The litigation-legal plugin in Anthropic's claude-for-legal GitHub repository includes a skill called `matter-intake`, which brings a new litigation matter into an in-house counsel's portfolio. You invoke it as `/matter-intake`, and you can add a matter name as an argument, although the name is optional. The skill is meant for the moment when the user says "new matter" or "intake this matter", or otherwise wants to add a matter to the portfolio. As with the rest of the plugin, what it produces is a draft for attorney review and not a legal conclusion.